Before making her MCP server's repository public, Ingrid worries that a stranger could open a pull request and walk off with the token that publishes to the MCP Registry, which is in preview. She is thinking of refusing outside contributions altogether.

GitHub's defaults already cover that case. Pull requests from forks receive no secrets and cannot push branches, so external contributors have no path to the token unless the repository is misconfigured in one of two ways. One is publishing from a `pull_request_target` workflow that checks out PR-head code, which runs with her secrets in the base-repository context. The other is running the publish job on self-hosted runners in a public repository, where fork pull requests may be able to schedule jobs. Ingrid can accept outside pull requests if she avoids both. People with write access are a separate risk, handled with a protected Environment secret.